The second half of 2027 holds all three tentative retirement points for the Claude Opus 5 series on the Claude API and the other Anthropic-operated platforms. Each is worded "not sooner than", and none of the three models has been deprecated: they are Active, or fully supported and recommended. July 24, 2027 is attached to `claude-opus-5` and September 22, 2027 to `claude-opus-5-5`. The latest of the three, December 21, 2027, is attached to `claude-opus-5-6`. Partner-operated platforms keep separate retirement schedules.